**Who graded the reports?**

New to evals here. When Anthropic says a Claude model scored around 60% on DeepResearch Bench II, did human experts mark the answers, or what?

**Answer:** A model marked them. In Anthropic's November 2026 runs, Claude Opus 4.6 acted as the judge and followed the benchmark's rubric protocol, in which research tasks are graded against expert-derived binary rubrics. Two cautions follow. The original benchmark uses a different judge, and an Anthropic model serving as judge may favor the house style. Anthropic's scores are also not comparable with the DeepResearch Bench II leaderboard, so a Claude figure from these runs shouldn't be set beside a leaderboard entry.